**How to restore cloud provider credentials for Claude Code**

Claude Code can be configured to use a cloud provider: Amazon Bedrock, Google Cloud's Agent Platform, or Microsoft Foundry. Each provider words its credential failure differently, but the likely cause is shared. The provider's command-line tool (CLI) is probably not authenticated in the shell you are using right now. Match the message you see, then follow the steps for that provider.

**Amazon Bedrock: `Could not load credentials from any providers`**

Confirm that your AWS credentials are valid by running:

```bash
aws sts get-caller-identity
```

**Google Cloud's Agent Platform: `Could not load the default credentials`**

This provider takes two steps. First, verify that both `ANTHROPIC_VERTEX_PROJECT_ID` and `CLOUD_ML_REGION` are set in your shell. After that, set application default credentials:

```bash
gcloud auth application-default login
```

**Microsoft Foundry: `ChainedTokenCredential authentication failed`**

Foundry offers two alternatives, and you pick one. You can confirm that `ANTHROPIC_FOUNDRY_API_KEY` is set. Otherwise, sign in with the Azure CLI, which lets the default credential chain find your account:

```bash
az login
```

Run these checks in the shell where Claude Code showed the error, since the likely problem is the authentication state of that current shell.